**Q: What goes in `package.json` for an MCP App I'm setting up manually? I mostly want to know how to build it and start the server.**

A manually set up MCP App in TypeScript uses one module setting and two scripts:

```json
{
  "type": "module",
  "scripts": {
    "build": "vite build",
    "serve": "npx tsx server.ts"
  }
}
```

Setting `"type": "module"` enables ES module syntax, which is the `import` style that the server file uses. The `build` script runs `vite build` to bundle the UI. The `serve` script starts `server.ts` through `tsx`, the tool that executes the TypeScript. Run `npm run build` before `npm run serve` when your server reads the bundled HTML from `dist`, because that folder is the build output.